Oliver wants to pilot Claude with Gong data in just one enterprise sales channel before telling the rest of the company. His plan is to save the credentials now, test quietly, and decide later which teams get access.

That order won't keep the pilot small. In Claude Tag, the first credential added for a service such as Gong from the **Claude's connectors** tab is on in every workspace and channel as soon as it's saved. If this is the organization's first Gong credential, clicking **Connect** lets Claude pull call summaries and deal context everywhere at once. An admin who wants narrower reach has to look at where a new connector applies before saving the connector. Oliver should therefore stop short of **Connect** and settle the connector's reach first.